**Getting a token for the Claude API's Federation endpoints**

Two routes lead to the credential needed for managing federation issuers, federation rules and rule workspaces in the Claude API. That credential is an OAuth access token scoped to `org:admin`, since Admin API keys are refused by the Federation endpoints. A workload identity federation (WIF) rule can supply the token. Alternatively, it can come from a login command with the scope given as a flag: `ant auth login --scope org:admin`.